# Decision guide: which permission path gives a Zoom app raw data?

The Zoom plugin's Windows raw video capture guide describes two routes to raw meeting data in the Zoom Meeting SDK. Raw Recording depends on local recording permission and shows a "recording" consent dialog. Raw Streaming depends on live streaming permission and shows a "streaming" consent dialog. The data is the same either way, YUV420 video and PCM audio.

**Is local recording enabled for the meeting?** Raw Recording requires it. If it is enabled, any one of these is enough:

- The SDK user is the host or co-host.
- The host has granted the SDK user local recording permission.
- The SDK user joined with an OAuth app privilege token.

**Should the app avoid asking the host for recording permission?** The token removes that step. The OAuth app requests the scope `Meeting_token:read:admin:local_recording` (admin) or `Meeting_token:read:local_recording` (user), calls `GET /meetings/{meetingId}/jointoken/local_recording`, and hands the token to the SDK in the `app_privilege_token` join parameter.

**Is Raw Streaming the intended route?** Here all three conditions must hold together:

- The current user has raw live streaming permission.
- The meeting host has a Pro, Business, Education or Enterprise account.
- The meeting host is licensed for live streaming.

**Is the app a non-host that lacks streaming permission?** It can ask at runtime through `IMeetingLiveStreamController`:

```cpp
IMeetingLiveStreamController* streamCtrl = meetingService->GetMeetingLiveStreamController();
streamCtrl->RequestRawLiveStream(L"My AI Bot", L"https://example.com/description");
```

The sample passes two wide strings, a bot name and a description URL. The `onRawLiveStreamPrivilegeChanged` callback tells the app when permission has been granted.